Choosing Amazon Bedrock for agent sessions means starting with Claude Managed Agents for Amazon Bedrock, because most of the usual session samples need changes on that platform and some material does not apply. Bedrock is one of four places where sessions are available, alongside Claude Platform on AWS, Claude Models on Google Cloud (Anthropic managed) and the Claude API. All four offer Claude Managed Agents as a beta, whose header is `managed-agents-2026-04-01`.